# Worked example: getting the Playwright MCP server running in Claude Code

A developer has registered the Playwright server in Claude Code under the name `playwright`. It is a stdio server, meaning that Claude Code runs it as a local program and talks to it over the Model Context Protocol (MCP). The server won't connect.

She starts by running the configured command herself:

```bash
npx -y @playwright/mcp@latest
```

Had the command errored, the message would have named what was missing, such as Node.js or a browser. It starts and waits for input, so the server itself works.

Next she runs `claude mcp get playwright` and compares the command shown with the one she just ran. They differ, and the likely cause is that she left out the `--` separator that goes before the server command in `claude mcp add`. (Before v2.1.285, `claude mcp get` printed no `Command` line for a stdio entry saved without a `type` field. On those versions, `claude mcp list` prints the command line either way.)

Her first attempt to add it again fails because the server already exists: that name is taken at the same scope. She could choose a different name, but she removes the old entry:

```bash
claude mcp remove playwright
```

If the name had existed at more than one scope, `remove` would have reported `exists in multiple scopes`, and she would have picked the copy with a flag such as `--scope local`. She re-adds the server with `--` placed before the `npx` command.

A teammate on another machine then sees the connection time out at startup, since a first run can be slow while `npx` downloads the package. He raises the limit, given in milliseconds:

```bash
MCP_TIMEOUT=120000 claude
```

The PowerShell form is `$env:MCP_TIMEOUT = "120000"; claude`.